An operations dashboard lets an agent read logs freely, but the engineer wants to click "approve" before it runs a shell command. In the Claude Agent SDK he handled this with `permission_mode` and `can_use_tool` (`permissionMode` and `canUseTool` in TypeScript). He needs the same control after moving to Claude Managed Agents (beta).

The equivalent is `permission_policy`, set per tool. Java and PHP call it `permissionPolicy`, and C# and Go call it `PermissionPolicy`. It takes one of three values: `always_allow`, `always_ask` or `auto`.

The engineer can give low-risk tools `always_allow` and use `always_ask` where he wants to review every call. With `auto`, the server evaluates each call, and one it evaluates as safe runs without reaching his client. When a call pauses for approval, his dashboard responds by sending a `user.tool_confirmation` event.